**Q: What are the basic calls for Dreams in Anthropic's TypeScript SDK? I just want to make one, look it up later and see what I've got.**

Dreams is a beta resource, reached through `client.beta.dreams`. Three methods cover what you describe:

```ts
const dream = await client.beta.dreams.create({ ...params });           // POST /v1/dreams
const found = await client.beta.dreams.retrieve(dreamID, { ...params }); // GET /v1/dreams/{dream_id}
const page = await client.beta.dreams.list({ ...params });              // GET /v1/dreams
```

Creating a dream and retrieving one by ID both return a `BetaDream`, the type for a single dream. Listing returns a different type, `BetaDreamsPageCursor`. Of these three methods, `retrieve` is the one that needs a dream ID, which goes in the first position.